**A planning conversation: Claude PDF input on AWS and on Google Cloud**

*Mira:* We run on both AWS and Google Cloud. Can I assume one set of PDF rules per cloud?

*Dan:* No. AWS has three Claude offerings and Google Cloud has two, and each has its own PDF terms.

*Mira:* Start with AWS.

*Dan:* Claude Platform on AWS handles PDFs through the Messages API and through Managed Agents. Amazon Bedrock covers those same two APIs but limits you to base64 sources, where the encoded file travels inside the request. Amazon Bedrock (bedrock-runtime) lists the Messages API alone, again base64 only.

*Mira:* So both names with "Bedrock" in them carry the base64 limit.

*Dan:* Right, and Claude Platform on AWS carries no such note.

*Mira:* And Google Cloud?

*Dan:* Look at who manages the offering. Claude Models on Google Cloud (Anthropic managed) supports PDFs in the Messages API and in Managed Agents. Claude Models on Google Cloud (Google managed) supports them through the Messages API, with base64 as the only source type.

*Mira:* My prototype uploads each PDF with the Files API and passes its `file_id`. Where would that break?

*Dan:* On the three base64-only platforms: Amazon Bedrock, Amazon Bedrock (bedrock-runtime) and the Google managed offering. In Python, the block for those looks like this, with `pdf_data` holding the base64 string:

```python
{
    "type": "document",
    "source": {
        "type": "base64",
        "media_type": "application/pdf",
        "data": pdf_data,
    },
}
```

*Mira:* Does any of this narrow the model list?

*Dan:* It does not. All five offerings list PDF support for all models.